**`workflow_run.status_idle`: a pause without an explanation**

`workflow_run.status_idle` states one thing, that a workflow run paused, and does not say why. The run is an execution of a multi-agent program written by an agent in Claude Managed Agents (beta). Reaching the session's budget produces the event. An interrupt is different: the pause that follows one might produce no event at all, so the absence of `workflow_run.status_idle` does not show that a run is still working.